**Blog posts, stored as ordinary strings. Best document type for Claude citations, and what will the pointers look like?**

Use the plain text document type, which the Claude API intends for simple text documents and prose. You send each post whole, and the API automatically chunks it into sentences, so no splitting code is needed on your side.

Each citation locates its passage with character indices that count from 0, with an exclusive end. Given the document "The grass is green. The sky is blue.", a citation of the first sentence has `start_char_index` 0 and `end_char_index` 20, and one of the second has 20 and 36. PDF documents are located by page number instead, and custom content by block index.